**Q: My claude-cookbooks research-agent containers keep running long after anyone has sent a message. I figured the server would exit on its own once it went idle. Is something broken?**

Nothing is broken. The research-agent server in `claude_agent_sdk/hosting/` does not self-terminate, so an idle server stays up until something else stops it. The interface contract assigns that job explicitly: "The orchestrator is responsible for killing idle containers."

The orchestrator is the operational machinery that runs the container, and the rule applies in all three tiers of the hosting example (local Docker, Modal and Kubernetes), since they all conform to the same contract. This concerns the server path. The separate ephemeral path, `run_once.py`, handles one prompt, prints the result and exits.